**Building a relay between a German supplier and a Korean factory with Claude. I only want the translated text back. Wording?**

Name both languages, the one coming in and the one going out, and then limit what Claude returns:

```
Translate the user's message from German to Korean. Respond with only the translation.
```

The first sentence identifies German as the source language and Korean as the target language, so Claude does not have to work out either one. The second sentence restricts the output to the translation itself, which suits a relay that forwards the text to the factory. The system prompt (the `system` parameter in the Messages API) is the most reliable place for a language instruction. For messages going the other way, swap the two language names.